Claude Cowork and chat are one Claude, according to the Claude Help Center. Cowork is Anthropic's product for collaborating with Claude on shared workspaces and long-running tasks, and chat is another way of working with Claude. The two carry different names, but the statement presents them as a single Claude and not as two separate ones.